**What can be done with session threads from Python**

Threads in a Managed Agents session can be fetched, listed and archived with the Anthropic Python SDK (beta), but the SDK lists no method to create, update or delete one. Fetching is GET `/v1/sessions/{session_id}/threads/{thread_id}`, listing is GET `/v1/sessions/{session_id}/threads`, and archiving is POST `/v1/sessions/{session_id}/threads/{thread_id}/archive`. All three deal in `BetaManagedAgentsSessionThread` objects and are found as `retrieve`, `list` and `archive` on `client.beta.sessions.threads`.

```python
# client: Anthropic Python SDK client
archived = client.beta.sessions.threads.archive(thread_id, session_id=session_id)
```